**`handleApiError` and empty results in the sample tool handler**

`handleApiError(error)` supplies the failure text in the sample search handler of the Node/TypeScript guide in Anthropic's mcp-builder skill, which covers v1 of the MCP TypeScript SDK. The handler's logic sits in a try/catch, and the catch block returns the function's result as text content rather than throwing. An empty search is treated separately, with a plain message of the form "No users found matching '<query>'".

```typescript
try {
  // API request omitted
  if (!users.length) {
    return {
      content: [{
        type: "text",
        text: `No users found matching '${params.query}'`
      }]
    };
  }
  // normal result omitted
} catch (error) {
  return {
    content: [{
      type: "text",
      text: handleApiError(error)
    }]
  };
}
```